`FINDINGS-TRIAGE.md` is the report of a Vulnerability Triage run, the Claude Security plugin's check of an existing findings list against your code in Claude Code. It's written to a new `CLAUDE-SECURITY-<timestamp>/` directory. Next to it sits `FINDINGS-TRIAGE.sarif`, which is the list that you supplied with the triage's verdicts added to it.